On a shoestring budget, a neighborhood tool library runs an agent that drafts one overdue reminder when asked. Its developer copied a config from a bigger project and found this line in it:

```yaml
multiagent: {type: "multiagent_20261001", workflows: {type: "enabled"}}
```

That line enables dynamic workflows in Claude Managed Agents, the feature for jobs that split across several agents or have many pieces, such as reviewing hundreds of documents. It should come out of this config, along with any system prompt line describing when to start a workflow run. There are two reasons, and either is enough. A single reminder is a simple job, and dynamic workflows stay off for simple jobs. The library also wants the agent's cost kept down, and each agent taking part in a workflow run consumes tokens.